Tagged projects and access to project tags are two prerequisites for reporting by project tag in the Usage and Cost Analytics API, a beta feature for Claude Enterprise. A project tag is a label on a claude.ai project, with a key such as `cost_code` and a value such as `CC-4410`. The organization must have access to project tags, and it must set the tag on its projects. It can do the tagging in claude.ai or through the Admin API.